Set Spend Limit, List Spend Limits, Get Spend Limit and Delete Spend Limit are the Claude API operations for an organization's spend limits. Setting and listing share one path, with POST and GET respectively. Retrieving or deleting a single limit takes its ID in the path.

```
POST   /v1/organizations/spend_limits
GET    /v1/organizations/spend_limits
GET    /v1/organizations/spend_limits/{spend_limit_id}
DELETE /v1/organizations/spend_limits/{spend_limit_id}
```